# Briefing: handling OSS clearance requests with `oss-review`

**Subject.** `oss-review` is a skill in the IP Counsel plugin (`ip-legal`) in Anthropic's GitHub repository anthropics/claude-for-legal. It performs an open source license compliance check on a dependency list, one library, or outbound code. Typical triggers are a question about whether a library can ship, a review of a manifest, SBOM (software bill of materials) or repo for copyleft obligations and license compatibility, and preparation of code for open-sourcing.

**Intake.** The skill notes that OSS clearance requests usually arrive through a ticketing system. Connected to Jira, Linear or Asana, it can watch for incoming requests, answer directly in the ticket, and track clearance status across requests. Its ticket replies can point out incomplete information, ask for the repo link, and return the license-family classification. A team with no connector pastes the ticket or describes the request, and requests are handled one at a time. Instructions for adding a ticketing connector are in `CONNECTORS.md` at the repo root.

**What a requester needs to say.** Claude is instructed to establish the deployment model before it classifies obligations. The four models are SaaS, distributed binary, internal only, and embedded. One dependency list carries different obligations under different models, so a list of packages alone does not settle the obligations.

**A flag to expect.** Some licenses make source code available without being OSI (Open Source Initiative) licenses. The skill flags these non-OSI source-available licenses and states that they are not open source. The ones it names are SSPL, BUSL, Commons Clause, Elastic License and fair-source.